**Adding your own text to the Claude Code system prompt**

To keep the Claude Code preset system prompt and attach extra instructions to it, a Python Claude Agent SDK program passes a dictionary as `system_prompt` in `ClaudeAgentOptions`. The Claude Cookbook vulnerability detection agent, published April 22, 2026, does this so that its agent carries the ground rules of the security engagement, which are stored in the string `ENGAGEMENT_CONTEXT`:

```python
system_prompt={"type": "preset", "preset": "claude_code", "append": ENGAGEMENT_CONTEXT}
```

The first two entries choose the preset, and the key that carries the custom text is `append`.